A redeploy of release 0.16.x or earlier of self-hosted Claude Managed Agents endangers the `/workspace` files of every session that ran after the upgrade. Creation date gives no protection in this case: a session created before the upgrade is at risk if it ran afterward. This differs from a database restore, where the sessions at risk are those created since the backup. Before you redeploy, write the files that you want to keep to a `.tar` file, one for each session.